**Shortest way to express "read-only" in IAM for Claude Platform on AWS?**

Use the `Get*` and `List*` wildcards under the `aws-external-anthropic` service prefix:

```text
aws-external-anthropic:Get*
aws-external-anthropic:List*
```

This works because action names follow the `VerbNoun` convention used across AWS, as in `GetModel` or `ListFiles`, and the verbs are assigned with discipline so that those two patterns draw a clean line around read-only operations. Writes carry other verbs, such as `CreateFile`, `UpdateSkill`, `ArchiveAgent` and `DeleteSession`. Keep in mind that reading includes content: `GetFile` permits downloading a file's bytes, and `GetBatchInference` permits downloading batch results.